A recipe-planning service runs on Claude Managed Agents (beta), and its developer wants it to use a newly released Claude model. The developer expects to hunt through the code for token limits, thinking options and history handling.

The switch is made by updating `model` on the agent definition, the server-side record of the agent. It takes effect on the next session created, apart from certain cases that keep the old model. In the Python SDK, with `agent` retrieved beforehand:

```python
updated_agent = client.beta.agents.update(
    agent.id,
    version=agent.version,
    model={"id": "claude-opus-5-6", "effort": "medium"},
)
```

The update replaces the whole `model` value, so any setting worth keeping goes in that object too. The developer leaves `max_tokens`, `thinking` and the conversation history alone, because Managed Agents manages all three and they need no change for a new model.